**Q: A `/math-proof:siege` worker finds a counterexample to the missing statement. Can the judge just exclude that class of objects and carry on?**

Generally no. The missing statement is the single unproved step in the judge's chain to the goal, tracked from round ESC_ROUND on. When a worker's result file has refuted it exactly as stated, the math-proof plugin's siege skill forbids rescuing it merely by excluding the counterexample's class. The one exception is when a PROVED ledger entry already settles that class and the chain says so. Otherwise the judge has two options: state a corrected missing statement and re-derive the chain for it in full, or record the line as dead and build the chain of the next most promising line.